Claude for Financial Services adds expanded services on top of the ability to connect Claude to financial data tools. It provides specialized Skills for institutional-grade analysis and frameworks, such as those for financial analysis or valuation. It also includes expert implementation support, which comes in the form of tailored onboarding, training and best practices.